**Turning on "Heads up" notes in Claude Code**

Notes about things you may have overlooked don't appear in Claude Code until you opt in. They come from a built-in mod, meaning a plugin that is part of Claude Code, called "You should know", which needs v2.1.287 or later. An attempt to enable it can answer that the plugin isn't installed in this project, or that your organization's policy blocks it; that happens when the mod is absent from `/plugin`. The command to type at the prompt is `/plugin enable cc-plugin-you-should-know@builtin`.